**My app withdraws a report-building tool with `tool_removal` while one of its async jobs is still going. Is that job's output lost?**

No, you can still deliver it. With mid-conversation tool changes, a beta feature of the Claude Messages API, an async call keeps accepting late results (results sent after the call's first one) once a `tool_removal` block has withdrawn its tool. Adding works too: a custom tool defined by a `tool_addition` block can have async calls.

The wait tool is the one to leave in place. Any request containing a running result or a late result needs the wait tool available after the last message, or it returns a 400 error.

On a message thread, expect a `thread_not_found` 404 error for running or late results of a tool that `tool_addition` defined.